**Q: Typing my skill script's full path into a Claude Code permission rule is tedious. Can't I just put a star in front of `render.py`?**

Avoid that. Claude Code runs a skill's script by its absolute path, and a `Bash()` permission rule is compared with the entire command line. A wildcard placed before the path would approve more than you meant to allow. Spelling out the exact path limits the approval to that one script:

```text
--allowedTools "Bash(python3 /path/to/my-plugin/skills/render-chart/scripts/render.py *)"
```

Here the only `*` comes after the full path. You need a rule like this when testing with `claude -p`, which can't pause to ask permission for the Bash tool call that runs the script.